`/plugin install <plugin>@claude-for-legal` is the Claude Code command that installs one of Anthropic's Claude for Legal plugins, with `<plugin>` replaced by the plugin's name. For the privacy plugin it reads:

```
/plugin install privacy-legal@claude-for-legal
```

After the install, Claude Code has to be closed and reopened. The project's QUICKSTART.md says this restart is not optional, since the plugin isn't live until it happens. Skipping it produces a "Command not found" error.